`run_time_unit` and `time_unit_flag` govern time units on the `routings` and `operation_actuals` tabs of the claude-for-manufacturing consolidated dataset. `run_time_unit` is `min`, `h` or `undeclared`, read from the header or a unit column and never inferred from the size of the number. `time_unit_flag` is set when a unit is undeclared, or when the two tabs use different units for the same part and operation; it names both units and computes no conversion. The figures in `setup_hours` and `run_time_per_unit` stay as the originating system states them.